`build-agent`, a skill in Anthropic's Small Business plugin that turns a recurring manual task into a reusable skill, explains its own purpose in terms of coverage. It says it is what keeps the plugin from having to ship every industry's workflow. No catalog, in its account, can cover a septic contractor's permit routine or an insurance agency's carrier commission reconciliation, so it lets those owners build such workflows themselves.